Kitchen supervisors at an airline caterer look up tray layouts and loading procedures in an internal knowledge base with several thousand entries. A developer has built a Model Context Protocol (MCP) server that searches it well. The server runs on the kitchen's private network, though, and giving it a public endpoint isn't possible. His stopgap is a weekly text dump pasted into Claude, which goes stale as menus change.

An MCP tunnel suits this case: Claude needs to use an MCP server, and that server can't have a public endpoint. The tunnel gives Claude a path to the private server so that it can search the knowledge base, and its connections start inside the network, so no inbound firewall rules are needed. MCP tunnels are available in Claude Enterprise and in research preview on Claude Platform. Had the server been reachable from the internet, a direct connection would be the choice.